Listing several items to retrieve in one request usually brings back all the tool calls together in a single response when the model is Claude Fable 5.1. That parallel behavior is the expected case on the Claude API. A different pattern, a lone call in each turn, is unusual and is tied to particular conditions: a coding or computer-use loop in which the task merely implies which independent calls should come next. Under those conditions the model might spread the calls across turns.